A backend developer uploads a large file from a fast sandboxed VM to a sluggish server and wonders whether the proxy in between will soak up the difference in memory. srt-proxy, the standalone proxy of Anthropic's Sandbox Runtime, applies backpressure instead of buffering. A slow upstream holds back the client's upload, and in the other direction a slow client holds back the upstream's response. The Bun runtime needs extra handling. For a handed-in connection, Bun's HTTP server keeps reading a request that has been paused, and it reports room to write while its socket's queue grows. Under Bun the proxy therefore pauses the socket and watches the queue itself.